A staff engineer keeps dismissing automated comments on his team's code changes because they flag things that the team stopped caring about months ago. He would like a reviewer whose standards change along with the team's.

Warp's PR review agent refines its own review criteria over time, according to the page for the webinar "How Warp builds self improving agents on Claude" on claude.com. The page describes Warp's agents as studying how a team corrects them and rewriting their own skills to do better next time. For the mechanics, the on-demand webinar gives developer-focused walkthroughs of how the agent refines those criteria, in its deep dives on the PR review agent and social listening. The PR review agent is also shown in a live demo.